**MCP primitives: who controls which?**

The Model Context Protocol (MCP) specification, version 2026-07-28, sums up its three server primitives, the building blocks that servers provide, in a control hierarchy:

- **Prompts** are user-controlled. They are interactive templates invoked by the user's choice.
- **Resources** are application-controlled. They are contextual data that the client attaches and manages.
- **Tools** are model-controlled. They are functions exposed to the LLM so that it can take actions.

Each primitive therefore has a different party in charge: the user for Prompts, the application for Resources and the model for Tools. A slash command, a file's contents and an API POST request illustrate the three in that order.